**Q: We run our own monitoring too, so I keep wondering about overlap. Doesn't Uber's open-source agent monitoring tool basically replace Anthropic's safeguards?**

Uber's Chief Information Security Officer, Philip Martin, described the relationship as complementary. In an Anthropic interview published October 13, 2026, he said that AI Detection and Response (ADR), Uber's open-sourced product for real-time telemetry and action in its agent harnesses, complements Anthropic's safeguards. Uber has its own view of agent activity, plus output from Anthropic's classifier. It can integrate both into its overall detection environment, "much like a traditional cybersecurity one." Martin said this enhanced data lets Uber detect when an agent is acting outside its bounds and respond in real time. The aim, he added, is to assemble context well enough to reach a decision as fast and with as much certainty as possible.